A delivery whose `data.type` is `vault_credential.refresh_failed` tells you that an MCP OAuth credential in a Claude Managed Agents vault failed to refresh. The payload names the affected credential in `data.vault_credential_id`. With the Python SDK, where webhooks sit under the `beta` namespace, a Flask handler can verify the delivery and raise an alert through its own `alert_oncall` function:

```python
event = client.beta.webhooks.unwrap(
    request.get_data(as_text=True),
    headers=dict(request.headers),
)
if event.data.type == "vault_credential.refresh_failed":
    alert_oncall(event.data.vault_credential_id)
```